**New to Claude Code here. Where do I tell it which secrets sandboxed shell commands shouldn't get at?**

That is the job of the `sandbox.credentials` setting, where you declare credential files and environment variables to protect from sandboxed commands. It is an object with six possible keys: `preset`, `files`, `envVars`, `allowPlaintextInject`, `awsPairs`, and `sigv4`.

Each entry identifies its target by a file `path` or a variable `name` and adds a `mode`, either `deny` or `mask`, which says how to protect it.

The setting is unset by default. In that state you still get some coverage, because Claude Code hides common credential locations by default, but only those locations are protected. The `preset` key controls that default list.